The Clinic Wait Time Project, Part 3 is the exercise in "Discernment for user experience", Lesson 7 of Claude Academy's "AI Fluency for Builders" course. It starts with the learner writing a design spec for their clinic app. The spec covers three things: user flows, information hierarchy and interaction patterns. With the spec written, the learner rebuilds the app with AI against it.